Showing an app's screen to participants and getting them to open the app themselves are separate actions in the Zoom Apps SDK. The first is done with `shareApp()`, and the second, an invitation to open the app, with `sendAppInvitation()`. For a link that should open in an external browser, the method is `openUrl({ url })`, which takes an object with a `url` field. The partner-built Zoom plugin's zoom-apps-sdk skill includes all three in its table of common APIs for `@zoom/appssdk`.